**Dividing a Claude prompt more finely without paying for the dividers**

Separating tool definitions from instructions, and instructions from documents, adds no fee for the separation itself in the Claude Messages API. What a request pays depends on the amount of content that gets cached and read back. The dividing markers are cache breakpoints, placed with `cache_control`, and they are free. The constraint on them is a ceiling rather than a price: a prompt can contain 4 at most.